**Code review: a team setup script for Claude Code**

A developer submitted these commands for teammates on macOS and Linux, some of whom use Claude Code with a Claude subscription:

```
# setup
echo 'export ANTHROPIC_API_KEY="your-api-key-here"' >> ~/.zshrc

# cleanup
sed -i '' '/ANTHROPIC_API_KEY/d' ~/.zshrc
```

**Comment 1: this overrides subscriptions.** Claude Code gives a key in `ANTHROPIC_API_KEY` priority over an authenticated subscription. Writing the key into a shell configuration file invites two common mistakes: people forget the line is there, and they assume they are on their subscription while the key is configured. Subscribers should skip the setup step.

**Comment 2: the change is never applied.** For zsh, the macOS default, follow the append with `source ~/.zshrc`. Tell people to restart their terminal too, as not restarting after an environment variable change is a common issue.

**Comment 3: bash is not handled.** Teammates on bash need the line in `~/.bash_profile`:

```
echo 'export ANTHROPIC_API_KEY="your-api-key-here"' >> ~/.bash_profile
source ~/.bash_profile
```

**Comment 4: the cleanup is the macOS form.** On macOS, keep the empty `''` argument and reload the file afterward:

```
sed -i '' '/ANTHROPIC_API_KEY/d' ~/.zshrc
source ~/.zshrc
```

Linux users run it without that argument:

```
sed -i '/ANTHROPIC_API_KEY/d' ~/.zshrc
```

Both cleanup commands name `~/.zshrc` only, so they do not touch a key written to `~/.bash_profile`.